**How to narrow a user lookup with `anthropic_organization_users`**

The `anthropic_organization_users` data source in the Anthropic Terraform provider (public beta) takes three optional arguments: `email` (String), `roles` (List of String) and `max_items` (Number). These steps show how to use each one.

**1. Look up by address.** Set `email` to filter by user email.

```hcl
data "anthropic_organization_users" "one" {
  email = "person@example.com"
}
```

**2. Check the organization type before filtering by role.** The values that `roles` accepts depend on it. In a Console or API organization, choose from `user`, `developer`, `billing`, `admin` and `claude_code_user`. In a Claude Enterprise organization, choose from `user`, `owner`, `primary_owner`, `membership_admin` and `managed`.

**3. List every role that should match.** A user passes the filter when their `role` equals one of the supplied values, since the values are OR'ed together. This block, written for a Console or API organization, matches users whose role is `admin` as well as users whose role is `billing`:

```hcl
data "anthropic_organization_users" "admins_and_billing" {
  roles     = ["admin", "billing"]
  max_items = 50
}
```

**4. Decide whether to cap the fetch.** `max_items` is the maximum number of items to fetch, so the block above fetches at most 50. Leaving the argument unset, or setting it to 0, fetches all items.

**5. Watch the empty values.** The two "empty" settings work in opposite directions. `max_items = 0` removes the limit, but `roles = []` matches nothing. A configuration that does not want to filter by role should omit `roles` instead of passing an empty list.